**`version` on `agents.update`**

In Claude Managed Agents (beta), `agents.update` accepts the agent's current `version` as an optional concurrency key. Leaving it out makes the update apply unconditionally, and the server increments the version itself. A script therefore has no need to read the agent before writing to it. This Python SDK call replaces a system prompt with no version supplied:

```python
BETAS = ["managed-agents-2026-04-01"]
updated = client.beta.agents.update(
    agent.id,
    system="Cite the standard's code next to every alignment claim.",
    betas=BETAS,
)
print(updated.version)
```

Include `version` if other writers might change the agent concurrently.